A retired teacher named Gordon keeps a folder of apps on his phone for taxes, audiobooks, travel and home repairs. Before spending an afternoon on setup, he wants to know exactly which of them Claude can link to.

Anthropic's Claude changelog entry "Fifteen everyday apps now connect to Claude" names every app reached by these connectors, which are the links between Claude and an outside service. The fifteen are AllTrails, Audible, Booking.com, Instacart, Intuit Credit Karma, Intuit TurboTax, Resy, Spotify, StubHub, Taskrabbit, Thumbtack, Tripadvisor, Uber, Uber Eats, and Viator.

Gordon can check his folder against that list. Two of the names come from Intuit (Credit Karma and TurboTax), and Uber and Uber Eats appear as separate entries. Any app of his that matches one of the fifteen can be connected to Claude.